**Text token cost of a PDF page**

Text token cost is the share of a PDF's tokens that comes from the words extracted from each page. On the Claude API it is typically 1,500–3,000 tokens per page, and content density decides where a page falls. At that typical rate, ten pages come to 15,000–30,000 text tokens, before the page images are counted. Standard API pricing applies, and PDFs carry no additional fees.